**Handling a job with hundreds of parts in Claude Managed Agents**

Some tasks split into many pieces, such as a review of hundreds of documents. For these, an agent in Claude Managed Agents can author a program that puts many agents to work phase by phase and then combines what they produce. The agent is the author of this program, known as a workflow, and the server carries it out as a background workflow run. The capability is named dynamic workflows. It is a beta feature used with the header `managed-agents-2026-04-01`.